**Q: I came across something called Aikido Security while browsing plugins for Claude Code. What does it actually look for?**

Aikido Security is a security-scanning plugin for Claude Code, listed in the Claude plugin marketplace. The scanning is powered by the Aikido MCP server, where MCP stands for Model Context Protocol. It detects three kinds of problem in code that you write or modify. The first is SAST vulnerabilities, meaning flaws found by static application security testing, which analyzes source code. The second is exposed secrets. The third is misconfigurations in Infrastructure-as-Code (IaC), the files that define infrastructure in code form.